**Q: Let me check my reading of the Zoom plugin's architecture: incoming Zoom events get verified first and queued, and only after that does anything process them?**

That reading is right. In the reference architecture of the "Automatic Skill Chaining: REST API + Webhooks" guide, from the partner-built Zoom plugin in Anthropic's knowledge-work-plugins repository, the asynchronous Zoom Event Pipeline has a fixed order. Zoom sends the event to a webhook ingress, the receiving endpoint, which does signature verification and URL validation. From there the event goes to a queue, and then to event processors. The last stage is state projection and downstream notifications. The queue thus sits between the point where events arrive and the code that acts on them.